Setting `eager_input_streaming` to `true` on a user-defined tool, in a request with streaming enabled, turns on fine-grained tool streaming for that tool. Every Claude model supports it, so `claude-opus-5-6` in this Python SDK example is only one option. Input fragments arrive unvalidated and might not add up to valid JSON.

```python
with client.messages.stream(
    model="claude-opus-5-6",
    max_tokens=1024,
    tools=[
        {
            "name": "get_weather",
            "description": "Get current weather for a city",
            "eager_input_streaming": True,
            "input_schema": {
                "type": "object",
                "properties": {"city": {"type": "string"}},
                "required": ["city"],
            },
        }
    ],
    messages=[{"role": "user", "content": "Weather in Paris?"}],
) as stream:
    for event in stream:
        print(event.type)
```